Running a one-person subscription business, Hannah keeps pasting Stripe details into Claude Code while she fixes billing code. She wants a direct connection, for this project only and for nobody else.

A local-scoped MCP server does that. MCP is the protocol through which Claude Code reaches external tools, and local scope keeps a server private and limited to one project. Either command works, because local is the default:

```bash
claude mcp add --transport http stripe https://mcp.stripe.com
claude mcp add --transport http stripe --scope local https://mcp.stripe.com
```

The command writes the server into the current project's entry in `~/.claude.json`. Run from `/path/to/your/project`, it produces:

```json
{
  "projects": {
    "/path/to/your/project": {
      "mcpServers": {
        "stripe": {
          "type": "http",
          "url": "https://mcp.stripe.com"
        }
      }
    }
  }
}
```

Since the entry is keyed by project path, Hannah should run the command from the billing project where she wants Stripe available.